**Does the `failed` flag persist between turns?**

I made it a module-level variable, and after one error my Python agent for Claude's `computer_toolset_20260801` skips everything forever.

**Answer:** Make it local, starting at `False` for each response. `handle_computer_action` below is your dispatcher to the action handlers.

```python
NOT_EXECUTED = "Not executed: an earlier computer action in this turn failed."


def process_tool_calls(response: Message) -> list[ToolResultBlockParam]:
    tool_results: list[ToolResultBlockParam] = []
    failed = False
    for block in response.content:
        if block.type != "tool_use" or block.toolset_name != "computer":
            continue
        result: ToolResultBlockParam = {
            "type": "tool_result",
            "tool_use_id": block.id,
            "toolset_name": "computer",
        }
        if failed:
            result["content"] = NOT_EXECUTED
            result["is_error"] = True
        else:
            try:
                result["content"] = handle_computer_action(block.name, block.input)
            except Exception as err:
                result["content"] = f"Error: {err}"
                result["is_error"] = True
                failed = True
        tool_results.append(result)
    return tool_results
```

An exception sets the error text, `is_error`, and `failed`, which halts only the rest of that turn. The `continue` assumes no other tool is declared.